**Q: My team uses Claude through Google Cloud, the Anthropic managed option. What URL and credentials do I use to see the work queue statistics for one of our environments?**

On Google Cloud (Anthropic managed), send the beta Get Queue Statistics request to `claude.googleapis.com`. Your project and workspace ID belong in the URL, under the `global` location, and the usual API path follows `/invoke`. For authentication, pass an access token printed by gcloud as the bearer token:

```bash
curl https://claude.googleapis.com/v1/projects/$ANTHROPIC_GOOGLE_CLOUD_PROJECT/locations/global/workspaces/$ANTHROPIC_GOOGLE_CLOUD_WORKSPACE_ID/invoke/v1/environments/$ENVIRONMENT_ID/work/stats \
    -H 'anthropic-version: 2026-10-21' \
    -H 'anthropic-beta: managed-agents-2026-04-01' \
    -H "Authorization: Bearer $(gcloud auth application-default print-access-token)"
```

Set `ANTHROPIC_GOOGLE_CLOUD_PROJECT`, `ANTHROPIC_GOOGLE_CLOUD_WORKSPACE_ID` and `ENVIRONMENT_ID` in your shell before running the command.